**Limits on a parked elicitation in `mcpdo`**

A parked elicitation in `mcpdo` is an MCP server's mid-call question that waits on the daemon because the command ran with `--format json` or without a TTY. It is cancelled after 10 minutes. Each connection holds one at a time, and `mcpdo` refuses other calls on that connection until the question is answered with `mcpdo elicitation/respond`. `mcpdo` is the experimental connection client in the `@modelcontextprotocol/inspector` package.